**Expressing an output format as a JSON schema in the beta Messages API**

A JSON schema that defines an output format is carried, in the Claude Platform's beta Messages API, inside a small two-field object. The schema itself goes in `schema`, whose declared type is `map[unknown]`. Beside it, `type` is set to `"json_schema"`. The API reference names this object `BetaJSONOutputFormat`.

```
type: "json_schema"
schema: map[unknown]
```